# Design note: covering success and failure paths in Claude Code mod tests

A Claude Code mod that calls a model, runs a process, or reads files and stored values depends on answers from outside. In tests run with `claude plugin test`, stubs registered through `on` provide them.

## Success path

```typescript
const saved = new Map([['count', 7]])
const usage = { input_tokens: 10, output_tokens: 5, cache_read_input_tokens: 0, cache_creation_input_tokens: 0 }

on('model.complete', () => ({ value: { isAnswered: true, text: 'PASS', usage } }))
on('process.run', ($, e) => ({ value: { exitCode: 0, stdout: 'done', stderr: '' } }))
on('store.get', ($, e) => ({ value: saved.get(e.key) }))
on('fs.read', ($, e) => ({ value: e.path.endsWith('notes.md') ? '# Notes' : '' }))
```

The `process.run` stub can vary its answer by `e.argv`, the argument list, or by `e.init`, which holds `cwd` and `timeoutMs`. The `fs.read` stub matches with `endsWith` because the path it receives is absolute.

## Failure path

All four stubs return `{ value }`, so each call can be made to reject in the mod by returning `{ deny }` instead:

```typescript
on('process.run', () => ({ deny: 'the reason' }))
```

Throwing is not a substitute, because the kit skips a stub that throws. Three calls don't reject: `ui.toast`, `ui.log`, and `ui.status`.

## Coverage

Any call that fails with `no implementation for` needs a stub, and a passing test can conceal that error, so list the mod's calls against the registered stubs. Leave `$.ui.invalidate`, `$.state`, and `$.session.append` off the list, since they need none. For `$.clock`, call `mock.clock(on)`; without it, `$.clock.now()` fails with `no implementation for clock.now`.